**Optibot Code Review for Claude Code: what the plugin is**

*Q: I saw something called Optibot in the Claude marketplace. Is that a separate app, or does it work inside Claude Code?*

It works inside Claude Code. Optibot Code Review is a plugin listed in the Claude marketplace, and it brings AI-powered code review directly into Claude Code. Its listing says that it catches three kinds of problem before they ship: production-breaking bugs, business logic issues and security vulnerabilities. That description is the listing's own claim about the plugin. To find those problems, Optibot analyzes local changes, compares branches and reviews patch files, which are files that record a set of code changes.